No alert reaches a platform's app when a customer disconnects its Claude Console organization. A sign can be a request billed to that customer failing with a 403 error, though other billing problems produce the same code. An existing link doesn't guarantee success either, since exhausted credit or a reached spend limit can still cause a refusal. Besides watching for errors, a platform using Anthropic's linked billing beta can check the Link status on its User profiles page in the Console.